A remodeling contractor uses only QuickBooks, so he assumes no sale can be counted twice. Then his office manager notices the same dollar amount on two lines of the customer sales report, both belonging to a client with several projects.

The business-pulse skill in Anthropic's Small Business plugin warns that picking a single revenue source is not enough, because one source can double-count too. According to the skill, QuickBooks' own sales-by-customer summary returns two rows for any customer that has sub-customers or jobs beneath it. One is a summary row for the parent customer. The other is a separate total row carrying the identical figure. The report's built-in top-customer list includes both.

The skill's remedy is to drop rows whose metadata type marks them as a total before ranking or summing, and to keep the parent summary row.